When Anthropic cannot establish where an organization's data is stored, a Compliance API delete of a project in the new projects experience, or of one of its files, removes nothing and returns a 503. Unlike a transient 503, this one is never a candidate for backoff and retry: its `x-should-retry` header is `false` in every case, and resending yields the same answer. Clients can recognize the condition by the error code `organization_data_location_unknown`.